**Review checklist for a `k12-lesson-plan-creation` math lesson**

These checks follow the math rules of `k12-lesson-plan-creation`, a lesson-planning skill in Anthropic's k12-teacher-skills repository. Names beginning with `shared` are keys in the skill's `lesson.json` output.

**The standard**
- It is quoted word for word exactly once in the plan, in a `special` callout under "At a glance". Other mentions use the code and a short gist.
- `shared.standard_code` and `shared.standard_text` contain the CCSS-M standard verbatim, and `shared.subject` is `"Mathematics"`.
- `shared.smps` names 2–3 SMPs (Standards for Mathematical Practice) verbatim, and "At a glance" names them as well.

**The opening sections**
- A one-line arc lists the phases with their minutes, so the period's shape shows before the detail.
- Materials are named plainly, as in "Number cards 0-20".
- "Learning goal" has a one-sentence Big Idea (the enduring understanding), a SWBAT ("students will be able to") statement and a Prerequisite.
- The Prerequisite gives the prior standard by code and one plain sentence on what students can already do and how today builds on it.

**The task and the scaffold**
- `shared.anchor_task` has a `teacher` launch script with a facilitation note and a `student` version in the second person.
- The visual scaffold has its own key, such as `shared.hundreds_chart`. It is a `data_table`, `number_line` or `fill_table` block, and it appears in the lesson plan beside the rationale.
- The scaffold is on the student page only if students work with it: a blank organizer, a number line to mark, or the data set that the problems analyze. A worked reference table remains with the teacher.

**The answers**
- The exit ticket and every answer key have been verified by working the problem, and each stated answer is the one the problem produces.
- The operation count matches the standard, so a one-step-equation lesson exits on a one-step equation.